**Retrying `tools/call` in the MCP ephemeral tool workflow**

The ephemeral tool workflow in Model Context Protocol SEP-2322 (Multi Round-Trip Requests, a Final Standards Track proposal created 2026-02-03) covers tools that keep no server-side state. When a server answers `tools/call` with an `input_required` result, the client sends the call again under a new JSON-RPC id. The tool `name` and `arguments` stay the same, and `params` gains the client's answers in `inputResponses` plus the server's `requestState`, echoed back. The SEP records the design as accepted, and the current MCP specification is authoritative.

```json
"params": {
  "name": "get_weather",
  "arguments": { "location": "New York" },
  "inputResponses": {
    "github_login": { "action": "accept", "content": { "name": "octocat" } }
  },
  "requestState": "foo"
}
```